**Q: I'm moving `anthropic_beta_skill` and our RBAC groups to the non-beta types with `moved` blocks. I assume I can bundle other edits into the same plan?**

A: No, apply the move by itself first. The Anthropic Terraform provider has allowed `anthropic_beta_skill`, `anthropic_beta_rbac_group` and `anthropic_beta_rbac_group_member` to move to the types without `beta_` since version 0.4.0 (2026-12-18), on Terraform 1.8 or later. Until the move is applied, a plan that changes or destroys the resource shows values that the configuration marks as sensitive. That is why the move should come before any other change.

Expect one side effect: a resource that has such a sensitive value plans an update that changes nothing.